**Test plan: refresh handling in a Python app that uses signing in with Claude**

These cases cover a recipe-sharing app built on signing in with Claude (beta; behavior can change). The function under test decides whether an email address counts as verified after a refresh. It receives already validated ID token claims.

```python
def record_sign_in(claims):
    return {"email": claims.get("email"),
            "verified": claims.get("email_verified") is True}

def verified_after_refresh(stored, claims):
    if claims["email"] == stored["email"]:
        return stored["verified"]
    return False
```

The stored record is needed because a refresh whose scopes include `email` delivers the account's current address with no `email_verified` claim, and that gap reveals nothing about verification. The app rewrites the record at every sign-in.

**Email cases** (refresh scopes include `openid` and `email`)

1. Verified at sign-in, address unchanged: expect `True`.
2. No `email_verified` at sign-in, address unchanged: expect `False`.
3. Verified at sign-in, address now different: expect `False`, because a new address is handled as unverified.

**Error cases** (stubbed refresh responses)

4. `invalid_grant`: the refresh token has expired or stopped being valid. Expect the app to start a new sign-in.
5. `invalid_scope`: the refresh requested something that the person hadn't approved. Expect a corrected request that drops `scope` or restricts it to approved scopes.
6. `invalid_client`: the client assertion failed, or **Offline access** is off on the app's **Permissions** tab. Expect an alert that names both possibilities, and expect the stored refresh token to be kept. Tokens that were still valid become usable again after **Offline access** is re-enabled.